In-house counsel at a manufacturer has dispute papers scattered across email, a shared drive and his desktop, and he wonders where an assistant will look first. In `--matter` mode, Step 1 of the `/chronology` skill in Anthropic's claude-for-legal repository sets an order:

1. Paths provided in the session, such as file paths, drive links and email exports.
2. The default matter folder, built from the document-storage pattern in the plugin's CLAUDE.md and expanded for the matter slug, for example `G:/Legal/Matters/acme-v-us-2026`.
3. Declared sources from the `Document storage` table in CLAUDE.md, filtered to those the matter might touch.

If sources look thin, Claude is told to ask: "I can build from what I have, but the chronology will be incomplete. Anything else to point me at? Key emails, contracts, internal memos, production letters?"